# Design note: how Claude Tag spend limits are layered

Claude Tag draws on the organization's usage balance for its work in Slack channels. A spend limit is a ceiling on that draw for each billing period. The controls are at `claude.ai/admin-settings/usage/claude-tag`, not on the main Claude Tag settings page.

## A ceiling is not a balance

Setting a limit funds nothing. An organization on the Team plan has to fund its usage balance first. Without that, Claude won't respond in channels, however high the limit.

## Three kinds of limit

- The **organization-wide limit** caps total Claude Tag spend across every channel.
- The **Default spend limit** applies to each channel that has no limit of its own.
- A **per-channel limit** is set from the channel's row in the per-channel spend table and applies in addition to the organization limit. Any channel can take one, even without its own scope.

## The default reaches beyond channels

Slack members who haven't connected a Claude account can DM Claude on the organization's bill for a limited time, up to $50 of usage each. The Default spend limit lowers that cap. At $20, for instance, each such member's DMs stop at $20. At 0, none of these DMs bill to the organization. A default above $50 leaves the $50 cap in place. An admin who lowers the default to restrain channels therefore changes the DM allowance too.

## Reading spend against the limits

The same page shows what each channel has spent against its limit in the current billing period. Usage covered by a promotional credit isn't counted and displays as $0.00. To see list-price spend with covered usage included, use the **Spend by channel** table at `claude.ai/analytics/claude-tag`.